**How to install MCP Tunnels on Kubernetes with Helm**

MCP Tunnels, currently in private beta, connects Claude to MCP servers in your private network with no inbound ports open. These steps assume a `values.yaml` with at least one route under `gateway.config.routes` and a Tunnels API token from claude.ai → Organization Settings → Connectors → Tunnels API.

**1. Install the chart.** Read the token with hidden input, then install into a dedicated namespace:

```shell
read -rs API_TOKEN && export API_TOKEN

helm install mcp-tunnel \
  oci://us-docker.pkg.dev/anthropic-public-registry/charts/mcp-tunnel \
  --version 0.1.0 \
  --namespace mcp-tunnel --create-namespace \
  -f values.yaml \
  --set api.token="$API_TOKEN"
```

**2. Revoke the API token.** Do this once the install completes. The `--set` flag keeps the token out of `values.yaml`, but Helm records it in its release history, the `sh.helm.release.v1.*` Secrets. Kubernetes does not encrypt Secrets at rest by default, so the token can be recovered from the cluster until you revoke it.

**3. Retrieve the tunnel domain.** The chart's setup Job writes the domain to a Secret. You need it to configure MCP servers in Claude.

```shell
kubectl get secret mcp-tunnel -n mcp-tunnel \
  -o jsonpath='{.data.tunnel-domain}' | base64 -d
```

**4. Optionally limit egress.** Setting `networkPolicy.enabled: true` in the values file restricts the tunnel pod's outbound traffic at the network level. Describe your upstream MCP servers in `networkPolicy.mcpServers` with pod label selectors or CIDR ranges. Egress rules that let cloudflared, Cloudflare's tunnel agent, reach Cloudflare's edge are already part of the policy. The option requires a cluster whose CNI (container network plugin) supports NetworkPolicy.